**Q: Can I log a nonconformance in Claude for Manufacturing if all I've got is "the part looked wrong"? I assumed you always need something to measure it against.**

Your assumption matches the rule in the ncr-writeup skill of Anthropic's Claude for Manufacturing plugin. The skill holds that a nonconformance is always against a specific requirement, never just "it looked wrong." By that standard, a nonconformance report (NCR) with no cited requirement is not an NCR. The rule carries downstream as well: the plugin's `root-cause-capa` skill blocks when it receives such a record and points back to ncr-writeup's requirement-citation reference. The observation itself can still be captured as a subjective finding, with an explicit statement that no measurable requirement was cited.